**Q: I assume /rc:apikey in the RevenueCat plugin for Claude Code only prints a key, and I write the setup code myself?**

That undersells it. The `/rc:apikey` slash command retrieves your RevenueCat project's public SDK keys, and it supplies ready-to-use code along with them. The code comes in Swift, Kotlin, or JavaScript. To use it, enter the command in Claude Code:

```
/rc:apikey
```

It is one of four slash commands in the RevenueCat plugin, which supports iOS, Android, and Web platforms. A second command also provides code: `/rc:create-app` includes SDK code snippets as it walks you through setting up an iOS or Android app with store credentials.